"Restrict verified-domain connectors to your enterprise," the Claude Enterprise setting that blocks outside Claude accounts from connecting services with a verified-domain email address, applies to these connectors: Airtable, Asana, Atlassian, Box, Canva, Figma, Gmail, Google Calendar, Google Docs, Google Drive, Google Sheets, Google Slides, HubSpot, Linear, Microsoft 365, Miro, Notion, Slack, Smartsheet, Tableau and ZoomInfo. Coverage depends on the identity information each service provides, and a connection that can't be evaluated is allowed.